**Which activity types can carry a transparency log position? All of them?**

No, only two. On the Compliance API Activity Feed, `GET /v1/compliance/activities`, the integer field `transparency_log_leaf_index` belongs to `anthropic_access` events and `cmek_preserve` events. These are the Access Transparency event types, the ones Anthropic appends to your organization's transparency log, which is in beta. An event of either type has the field whenever it has a leaf, meaning an entry in that log. Every other activity type on the feed never carries it, so its absence there is normal and needs no follow-up. A verifier can narrow the feed to those two types first:

```python
LOGGED_TYPES = {"anthropic_access", "cmek_preserve"}
candidates = [e for e in events if e["type"] in LOGGED_TYPES]
```

Here `events` is a Python list of parsed Activity Feed events.